A research director, Olu, asks which models each claude.ai Project relied on last month. His analyst plans one request covering thirty days, split by both Project and model.

That plan needs changing. On the Claude API's Get Token Usage By Dimension endpoint (beta; `read:analytics` or Admin API key), grouping by `claude_project_id` or a Project tag together with any other dimension has three requirements: daily buckets or none, an explicit `ending_at`, and a date range of at most 3 days. The analyst can cover the month with a series of short requests:

```
GET /v1/organizations/analytics/usage?starting_at=2026-04-01T00:00:00Z&ending_at=2026-04-04T00:00:00Z&group_by[]=claude_project_id&group_by[]=model&time_bucket_width=1d
```

Hourly and per-minute buckets are not allowed in this combination. A parent organization's API key can't group this way at all, and the `claude_project_id` dimension is available only to Claude Enterprise organizations.